**Cleaning up comment threads on a Miro board**

When a team's discussion is spread across comments on a Miro board, Claude can gather it into a clear list of action items on that same board. Reading the comments, answering within a thread and resolving them are also things Claude can do there. These agentic actions are offered by the Miro connector on the claude.com marketplace.